**Should I size the token limit to the JSON that I expect back?**

*Hi all! I measured a typical schema-constrained response from the Claude API and set `max_tokens` just above it. I never asked for thinking, so I figured nothing else could use up the budget. Is that sound?*

That's too tight. For structured outputs, give `max_tokens` room for about twice the output you expect, and include thinking in that estimate. Two things besides the visible JSON can use the limit:

- **Thinking tokens.** They count toward `max_tokens`, and thinking is on by default for many Claude models, so it may be active without your asking.
- **Output that isn't returned.** It can count toward the limit too.

If the limit is too low, the response has `stop_reason: "max_tokens"` and might not match your schema.